**Q: I've been treating the marketplace dates as Unix timestamps and assuming every marketplace has a commit hash. Is that safe?**

Neither assumption holds for the Claude API's List Plugin Marketplaces endpoint (`GET /v1/organizations/plugin_marketplaces`). Both `created_at` and `last_sync_ended_at` are RFC 3339 date-time strings, and `last_sync_read_sha` is a Git commit SHA:

```json
"created_at": "2026-03-14T09:26:53.589793Z",
"last_sync_ended_at": "2026-03-14T09:26:53.589793Z",
"last_sync_read_sha": "9fceb02d0ae598e95dc970b74767f19372d61af8"
```

For a marketplace that isn't synchronized from a repository, `last_sync_ended_at` and `last_sync_read_sha` are both null. The SHA is also null until a synchronization attempt has first read the repository. The endpoint is in the Plugins API, which only Claude Enterprise organizations can use; it excludes Claude Platform (Claude Console) organizations and those with HIPAA readiness enabled.